Mei-Ling manages infrastructure at a regional logistics company and is drawing an architecture diagram for a new agent that will operate carrier websites. One box has no home yet. She can't tell whether the browser belongs on Anthropic's side of the diagram or among her company's own systems.

With Anthropic's browser use tool, `browser_toolset_20260801`, the browser goes on her side. Anthropic doesn't run the browser actions, so the browser stays in the developer's environment. The tool is a client toolset, and it works inside the viewport of a browser that the developer's application hosts.

In practice, Mei-Ling's team has to plan for hosting that browser in its application. The agent, built on an API account, then reads pages and acts in that hosted browser, using features such as form input, tab management and screenshot-and-click control.